**Keeping a task to the right tools**

Marguerite, a literary agent, has linked several services to Claude over time. She wants Claude Cowork to draw on her document storage for a submissions summary and leave her email out of it, and so far she has just typed "don't touch my inbox" into each request. Cowork users control which connectors Claude can use in two places: the "+" menu in the chat box, and the Customize > Connectors page at claude.ai/customize/connectors. Marguerite can use either one to decide which connectors are available to Claude. This is separate from the mode selector in the chat box, where Manual, Auto, and Skip determine when Claude asks permission before an action. A connector tool whose permission is set to "Blocked" is denied in all three modes.